**Design note: checking extended thinking requests before they reach the Claude API**

Our client wrapper will inspect every request that turns on extended thinking, the setting in which `thinking.type` is `enabled` and `budget_tokens` gives Claude a fixed thinking budget. Five known mistakes make the API reject such a request. All five come back as a 400 `invalid_request_error`, so the status and error type can't tell them apart, and our logs must keep the message text.

| Check | Message from the API when it fails | Correction |
|---|---|---|
| The model has extended thinking | Starts with `"thinking.type.enabled" is not supported for this model.` | Migrate to adaptive thinking and effort |
| The budget is at least 1,024 | `thinking.enabled.budget_tokens: Input should be greater than or equal to 1024` | Use 1,024 or more |
| The budget is below `max_tokens` when interleaving isn't in effect | Starts with "`max_tokens` must be greater than `thinking.budget_tokens`" | Raise `max_tokens` or lower the budget |
| The budget fits the context window under the interleaved thinking beta | "`thinking.budget_tokens` should not exceed maximum possible tokens in the context window." | Lower the budget to the context window size or less |
| Tool use isn't forced | `Thinking may not be enabled when tool_choice forces tool use.` | Set `tool_choice` to `auto` or `none` |

The wrapper needs to know whether interleaving, meaning thinking after tool results through the `interleaved-thinking-2025-05-14` beta, is in effect, because the two upper-limit checks depend on it. Boundaries differ too. A budget equal to `max_tokens` fails without interleaving, while a budget of exactly 1,024 meets the minimum. For the last check, both `any` and a named tool count as forcing tool use.